Lena's logistics company has three Claude organizations sitting outside its central setup: a data team's Claude Platform organization, a small Team plan, and a regional office's Claude Enterprise organization. She wants all of them under the company.

As a parent organization admin in Claude centralized management, a beta on Enterprise plans, she works from the Organizations page at admin.claude.com and selects "Invite" under Merge organizations. Inviting an organization to the parent, the level that represents the company, is self-serve for Claude Platform organizations and Team plans on a verified domain, so she can invite the first two herself if they are on one. The Claude Enterprise organization can't be brought in that way, and she has to contact her account team for it. One more exception applies during the beta: a Claude Platform organization bought through the AWS or Azure marketplace can't join a parent.